The Messages API and the Token Counting API now accept requests of up to 128 MB on the native Claude API. Anthropic raised this request size limit from its earlier value of 32 MB, so a single request to either API can be four times as large as the previous ceiling allowed. The change covers both APIs together.